**Keeping a token inside one customer's tenant**

An access token that a connector's authorization server returns to Claude in exchange for a signed identity assertion must cover a single customer tenant, called a workspace. The server therefore searches for the user among that workspace's members and nowhere else. How it searches depends on who issued the assertion, which it reads from `iss`: Claude's issuer URLs have exactly the host `identity.anthropic.com`. These rules make up the user lookup of Enterprise Managed Auth, the feature that connects Team and Enterprise plan users to an MCP server without an OAuth consent screen.